A shared folder at a dental-supply wholesaler holds four files named `ca.crt`, left over from past projects. The developer who maintains the stock-check assistant must note down which signer is being retired and isn't sure which file counts. The assistant connects through a Claude Enterprise MCP tunnel, and the company supplied the server certificate.

The correct file is the `ca.crt` of the certificate authority (CA) that signed the `tls.crt` now deployed. Recording that CA's fingerprint is the first step after preparation. From the directory that holds the file, run:

```bash
openssl x509 -in ca.crt -noout -fingerprint -sha256 | cut -d= -f2 | tr -d : | tr A-F a-f
```

Keep the output in your records. At the end of the replacement, once a tool-call test passes, an Owner revokes the CA with this old fingerprint under **Certificates**.